Marisol, a freelance web developer, saw a forum post praising an add-on for her terminal coding assistant. She assumed it was just a bundle of prompts and was about to install it without looking.

What she found is a Claude Code plugin. Once installed, a plugin can execute arbitrary code on her machine with her own user privileges, so it needs a review before installation.

In a Claude Code session she runs `/plugin`, selects the plugin and reads the **Will install** section of the details pane. It lists the plugin's commands, agents, skills, hooks, and MCP and LSP servers. That list shows that a hook exists but not what it runs, so she also opens the plugin's directory in its repository. There she reads `hooks/hooks.json` for each hook's command, `.mcp.json` for each server's command or URL, and every file in `bin/`.